TPM (tokens per minute) and RPM (requests per minute) limits are handled separately in Claude in Amazon Bedrock. The default TPM quota is 2 million input tokens per minute, and requests for up to 5 million input TPM and 500,000 output TPM need no additional Anthropic approval. AWS enforces RPM limits on the Bedrock side, so RPM adjustments are a matter for AWS Support.